**One root-owned copy for everyone**

At Ingrid's company, only root installs software on the Linux development servers. She doesn't want Claude Desktop placing its programs in each engineer's home folder.

For SSH remote sessions, Claude Desktop normally runs its remote server and Claude Code from the SSH user's home directory. With `sshHostProgramsPreinstalled` set to `true`, it uploads neither program and runs both from `/usr/libexec/claude-desktop-ssh`, a folder on the host that root owns. Ingrid installs the two programs there first. The key requires Claude Desktop 6.6395.0 or later, or 6.6395.1 or later on a Mac.

A colleague assumes that this also confines what engineers' accounts can run. It doesn't: the key doesn't restrict other code that runs under the SSH user's account, so it isn't a security boundary against that account.